A lawyer who wants to compare documents and look up the firm's clients, matters, relationships, finances, and experience without leaving Claude can find a marketplace entry aimed at both jobs. It promises comparison with a "legal-grade redline" alongside search of the firm's own information. That entry is Litera, listed in the Claude marketplace at claude.com/marketplace/plugins/litera and offered to existing Litera customers.